Yuki teaches English to adult beginners. The reading passages she gets from an AI chat tool look polished, so she prints the first version, and then watches her class stall on vocabulary well above their level. She wants a routine for checking and improving a draft before it reaches students.

The routine taught in "AI Fluency for educators," a course on Claude Academy, is the Description-Discernment loop. It takes its name from two of the 4Ds in the AI Fluency Framework; the other two are Delegation and Diligence. Participants learn to use the loop to evaluate AI-generated materials and refine them, and the standard for both steps is their students' needs. Applied to Yuki's class, a passage gets judged against what adult beginners can handle and is refined before she prints it.